`$FILE_ID` is the only identifier in the URL that downloads a session file from Claude Managed Agents (beta). A `GET` to `https://api.anthropic.com/v1/files/$FILE_ID/content` returns the contents of that file, and the session ID appears nowhere in the request. With cURL, `-o downloaded_file.txt` writes the response to a local file. Two headers go along, `x-api-key` and `anthropic-version: 2026-10-21`:

```bash
curl "https://api.anthropic.com/v1/files/$FILE_ID/content" \
  -H "x-api-key: $ANTHROPIC_API_KEY" \
  -H "anthropic-version: 2026-10-21" \
  -o downloaded_file.txt
```